**New version of projects (beta) and Claude Science**

The new version of projects in Claude, which is in beta, has two limits for Claude Science. First, Claude Science doesn't work in shared projects yet, so use a project that's private to you or start a new chat outside the project. Second, a website or database lookup can fail inside a project of this version, for example one that needs your saved API key. In that case, start a new chat outside the project.